An operations manager at a furniture retailer pastes every document she has into Claude before asking a question, hoping more material means better answers. Her usage is higher than she expected, and she is not sure which of Claude's answers come from her files.

There are two possible origins. Everything Claude knows about the world was either baked into the model during training or is part of the current context. Claude Academy explains this in "How context affects Claude's performance and cost". It covers where Claude's answers come from, where a person might be using more tokens than expected (tokens being the unit in which Claude usage is measured), and how to be intentional about the tradeoff between cost and quality. She can open it from the AI Fluency collection, under "Understand how AI behaves".